**Q: Which thinking effort should I choose for computer use on a Claude 4.6 model?**

Effort sets how deeply the model reasons before acting. Anthropic's May 13, 2026 article "Best practices for computer and browser use with Claude" recommended medium as the default for Claude 4.6 models because it has the best accuracy-to-cost ratio. For Claude Sonnet 4.6, the relevant arguments to `client.beta.messages.create` look like this:

```python
model="claude-sonnet-4-6",
thinking={"type": "adaptive"},
output_config={"effort": "medium"},
```

Anthropic recommended low for high-throughput or cost-sensitive workloads. High was its choice for complex one-shot tasks that must succeed on the first attempt, with the note that medium may reach the same eventual success rate if your system supports retries.